**Effort: same model, different depth**

Effort, sent on the Claude API as `output_config.effort`, scales two things: how deeply the model thinks and how deep its tool calling goes. The model itself is untouched, which is why effort is swept before any model swap is considered as a way to cut cost. Not every model exposes an effort parameter, so support has to be confirmed for the model in use first.

```json
{"output_config": {"effort": "low"}}
```